Several days of weaker performance follow when a paused ad campaign is switched back on, because the campaign re-enters the learning period. Turning ads back on therefore has a cost, just as turning them off does. Anthropic's small-business plugin records this in the Change Playbook of its ad-manager skill, which says "Restarting is not free either" and instructs Claude to tell the owner about the expected slump.